**A fresh token arrived, but the turn has run long enough**

An application drafting a manual has resumed the same turn nine times and receives a tenth token. It isn't obliged to use it. A turn can pause many times, so the application should define its own limit and stop there. The other reason to stop comes from the response itself: `stop_details` no longer offers a token of type `available`. A response shaped like this one can still be resumed:

```json
"stop_details": {
  "type": "max_tokens",
  "resumption": { "type": "available", "token": "Er0BCkYIBxgC..." }
}
```

These two stopping rules belong to Resumable Messages, in beta on the Claude API under the header `resumption-2026-10-08`.